"Approved for what, exactly?" a product manager at a fleet-maintenance software company asks after seeing a single green check beside a trucking customer's name. The developer needs a breakdown for the account page.

The company offers Enterprise Frontier Safeguards (EFS) through Claude Platform, and the breakdown is already in the customer's user profile. Retrieving it with `GET /v1/user_profiles/{id}` returns `programs.efs`, whose `features` field says what the approval covers. For an approved profile, it reads:

```json
{
  "status": "active",
  "features": {
    "data_retention_exemption": { "status": "active" },
    "cmek": { "status": "active" },
    "storage": { "status": "active" },
    "human_review_exemption": { "status": "active" }
  }
}
```

There are four features, and each is an object with its own `status` of `active` or `inactive`. The account page can show one line per feature, reading each nested value separately, since a feature can turn `inactive` while the outer `status` stays `active`.